For the same money, did a second model buy more passed coding attempts than one model at two effort levels? Anthropic's October 2026 benchmark of 134 repository tasks on Claude Managed Agents could not show it. Both intervals span zero: 2.3 points fewer to 3.2 more (0.5 more at center) when the Claude Opus 5.5 orchestrator had a delegation prompt for its Claude Haiku 5.5 subagents, and 1.2 fewer to 3.3 more (1.1 more) when it did not. The yardstick, calculated and not executed, was a split of tasks between Claude Opus 5.5 at `low` and at `medium`.